The context window is how much of a conversation Claude can keep in view at once in Claude Desktop on Claude for Government. It is measured in tokens. A token is a short piece of text, roughly a word or part of one. Some models offer a window of about one million tokens, written 1M, which is larger than a window of about 200,000 tokens, written 200K.